**`MessageCreateParams` exists in two namespaces (Anthropic C# SDK)**

`MessageCreateParams` is the request type for creating a Claude API message, and both `Anthropic.Models.Messages` and `Anthropic.Models.Beta.Messages` define it under that name. Importing the two namespaces together leaves it, and the other unprefixed names, ambiguous, which the compiler reports as CS0104. Importing the Beta namespace alone is the safest choice. Where non-beta types are required too, an alias separates the pair: the bare name means the beta type, and `NonBeta.MessageCreateParams` means the non-beta one.

```csharp
using Anthropic.Models.Beta.Messages;
using NonBeta = Anthropic.Models.Messages;  // only if non-beta types are also needed
```